The Descript plugin for Claude supports three ways to publish or export work, according to its Claude marketplace listing. It can create a shareable video link. It can export subtitles in SRT format, a subtitle file type. It can also send an editable timeline to Premiere Pro, DaVinci Resolve, or Final Cut Pro.